Losing every connector, built-in integration, and desktop extension at once, along with network egress, cloud sessions, cloud scheduled tasks, and Remote Control regardless of their earlier state, is what a Claude Enterprise organization should expect when it enables HIPAA for the first time and so receives the unified HIPAA configuration. Some default connectors are removed outright. Sharing chats outside the organization, computer use, feedback, and ratings and surveys are among the features no longer available. The one cloud exception is unified Claude, which may remain on with code execution where members already had access. The changes of the chat-only move apply too.